**User-invocable skills as commands (Claude Agent SDK)**

A user-invocable skill is one you can run yourself by sending `/<name>` in a prompt, and in Claude Agent SDK sessions its name joins the available commands automatically. Dispatching a skill you wrote, for example `/security-check`, therefore works just as running a built-in command does. The default leaves both paths open: you can invoke any skill, and so can Claude. The frontmatter of the skill's `SKILL.md` file can restrict either path.